An enablement lead, Sofia, keeps a shared document of long prompts that her reps paste into Claude: one for getting ready for calls, one for writing them up, one for going through the pipeline, one for the forecast. The copies drift apart as people tweak them.

The Sales plugin for Claude covers those four jobs. It adds ready-made skills for call prep, call summaries, pipeline reviews, and forecasts, where a skill is a saved set of instructions for one task. After adding the plugin, a rep runs a skill in any chat by typing `/` and the skill's name, such as `/call-prep`. Sofia's team has its own way of working deals, and the plugin can be customized so that its skills follow the team's process.